**`claude gateway` and telemetry from the host process**

`claude gateway` runs Claude apps gateway, and its host process is the Claude Code CLI itself. The command operates under the same third-party rules that apply to Claude Code deployments on Amazon Bedrock and Google Cloud's Agent Platform. As a result, the host process doesn't send telemetry to Anthropic. Versions before Claude Code v2.1.227 were an exception: they sent startup telemetry and one `HEAD` request at boot.